**I've seen a couple of tool names from NumbersGame MCP Square, and both started with `square_`. Is that true of all of them, and how many are there?**

Yes, every tool carries the `square_` prefix, and there are 24 of them. NumbersGame MCP Square, also called Numbers Game – Square, is the Claude marketplace plugin that lets accounting firms book clients' Square point-of-sale activity into QuickBooks Online or Xero. Seven of its 24 tools are:

```
square_onboarding_assess
square_setup_accounts
square_status
square_list_locations
square_list_catalog
square_get_revenue_mappings
square_remove_revenue_mapping
```

The other 17 have names that refer to period summaries, payouts, tie-out, aging, customers, invoices, orders and subscriptions.